A batch in Claude's Message Batches API is a group of Messages API requests submitted together for asynchronous processing. Its size has two limits: up to 100,000 requests, or up to 256 MB. Both a count and a data size therefore matter when deciding how many requests to put into one call to `POST /v1/messages/batches`.